**Q: Is Efficient mode all-or-nothing? I'd want it for our support team's role but not for the whole company.**

It can be scoped to roles. On Enterprise plans, Owners have two places to turn on Efficient mode for the new unified Claude experience (Chat and Cowork unified). The Models page turns it on for the whole organization, and each custom role's Models tab turns it on for that specific role. In your case, an Owner would open the support team's custom role and enable it on the Models tab. Efficient mode limits members to Sonnet and Haiku models in the new unified Claude experience and starts new sessions on Claude Sonnet 5.5 at low effort, a default that Anthropic may update. Other products aren't affected.